An insurance-quote chatbot on Microsoft Foundry began failing on every turn. The developer had just marked the standard Claude Opus 5.5 model as supporting higher speed, copying an approach meant for `bedrock`.

In self-hosted Claude Managed Agents, the `foundry` inference provider treats fast mode differently: it is a separate model. Setting `fast_supported` on the standard `claude-opus-5-5` model there makes every turn fail for agents that request fast mode, meaning those with `speed` set to `"fast"`.

The fix starts with removing `fast_supported` from the `claude-opus-5-5` entry. For fast mode, the agents use the separate `claude-opus-5-5-fast` model, which has to be deployed in Microsoft Foundry under that name and added to the settings file, and they leave out `speed`. Every request to that model runs in fast mode and costs more than the standard price, which the chatbot's budget should account for.